**Completion feedback changes are tracked per product**

Watching completion feedback settings through the Compliance API call `GET /v1/compliance/activities` requires matching two update types, because Claude.ai and the Workbench are recorded separately. Both kinds of change are listed in the `updates` of `claude_organization_settings_updated` activities and carry boolean or null values for the state before (`previous_value`) and after (`current_value`). The Claude.ai setting is reported as `claude_ai_completion_feedback_enabled`, and the Workbench setting is reported as `workbench_completion_feedback_enabled`.